Suppose a team groups its Claude API preserved-thinking failures by pattern word and finds three buckets that look like three separate bugs. All of them may trace back to one function that summarizes early turns and keeps the latest ones verbatim, since the label depends on the amount removed. Grouping by kind (`blocks_removed` or `blocks_replaced`) and checking `prefix_diff.py` attribution lines such as `messages[i..j] removed` points to that compaction. The three labels it can produce are `tail_kept`, `compaction_summary`, and `unknown` with `kind=blocks_replaced`.